**Where do my agent's tokens live in Claude Managed Agents?**

They live in Vaults, the feature of Claude Managed Agents that handles credentials out of the box. Tokens for tools like MCPs, CLIs, and GitHub repos are stored in a separate vault outside the sandbox, and a proxy fetches and decrypts them only on demand.

With Vaults, a team doesn't need to run its own secret store or transmit tokens on every call, and it doesn't lose track of which end user an agent acted on behalf of. Two protections apply to the stored credentials: they are secured with envelope encryption before storage, and retrieving them requires a signed request token for verification.